**Q: Our brand has a very particular way of talking. With Kodif, I'd just be choosing a tone like "friendly" from a list, wouldn't I?**

No, Kodif goes further than presets. The customer support automation platform uses customizable personas, so a company can provide detailed brand instructions in place of simple options like "friendly" or "supportive." The purpose is consistent communication with customers. According to Anthropic's case study, Claude's ability to understand and maintain a brand voice through these personas was something that set it apart for Kodif, beyond accuracy. The case study doesn't tie the persona feature to a Claude version, though it names Claude 3.5 Sonnet when quoting Kodif's CEO on accuracy.